**Weird one: the `ant` CLI worked against my local server, I reran `docker compose up` in that same window, and now no turn succeeds. This is self-hosted Claude Managed Agents. Did I break something?**

Most likely the server is now calling itself. The window you use for `ant` has `ANTHROPIC_BASE_URL` exported as `http://127.0.0.1:8400`, your own server's address. When `docker compose up` runs there, Compose passes that variable to the server, which then sends its Claude API calls to its own address. Every turn fails, or the readiness check stays `degraded`.

Switch to a terminal where `ANTHROPIC_BASE_URL` isn't set and start the stack again:

```bash
docker compose up -d
```

If turns still fail with the variable unset, the cause is something else, and `docker compose logs -f cma-server` shows what failed.